A developer at a car-rental chain wrote a script that warns the security team whenever their prompt-approval server hears nothing from Claude for a while. It also fires on quiet weekends, so people ignore it.

A direct signal exists. Inference hooks, the Claude Enterprise feature that asks an AI security server for verdicts, have a circuit breaker that stops contacting the server after sustained failures attributable to it. Each trip notifies administrators in the claude.ai notification center and adds an `inference_hooks_circuit_breaker_tripped` activity to the organization's Activity Feed. A security team or vendor can alert on that activity from monitoring it already runs, such as a SIEM that ingests the feed.

The alert rule should expect one activity per trip, not one per affected request. The activity is recorded only if the Compliance API is enabled for the organization, so that has to be set up first.